Checkboxes, dropdown arrows, system tray icons, tree view expand/collapse buttons and small toggle switches are the interface elements that challenge a computer use agent built on Claude Opus 4.7 or the Claude 4.6 family. Buttons, input fields and standard menu items, being large or medium in size, are clicked reliably at every resolution within the safe zone. The underlying pattern, that accuracy falls as target size shrinks, is stated in Anthropic's May 13, 2026 computer and browser use best-practices guide.